**How to share a project-level CLAUDE.md file with a team**

A CLAUDE.md file is a special file that Claude automatically pulls into context when a new conversation starts in Claude Code. The steps below follow Anthropic's guide "Scaling agentic coding across your organization."

1. **Decide what to write.** The guide calls CLAUDE.md files an ideal place for repository etiquette, developer environment setup and any unexpected behaviors particular to a given project. It also has pilot users, the first group of developers in a rollout, record coding standards, gotchas and best practices there.
2. **Name and place the file.** Call it `CLAUDE.md` and put it in the repository root.
3. **Check it into git and commit it to the main branch.** Checking it in lets you share it across sessions and with your team. With the file on the main branch, every developer who clones the repository automatically inherits the project's Claude Code configuration and context.
4. **Iterate on the content.** Anthropic advises taking time to refine the file as you would any other agentic prompt, and warns that "The devil is in the details!"
5. **Keep it current through pull requests.** Give changes to the file the same rigor as documentation updates. Include an update in the pull request when architectural decisions change, new development patterns emerge or team conventions evolve.

Anthropic's reason for sharing the files is that their real power emerges when they are shared strategically across teams and organizations, where they form a knowledge layer that scales AI-powered development.